**Reading the event stream, how can I tell which MCP server a tool call belongs to?** *My agent connects to three of them.*

Look for the server's name. In Claude Managed Agents (beta), each Model Context Protocol (MCP) server is declared in the agent's `mcp_servers` array with a required `name`, and that `name` is surfaced on MCP tool events in the session event stream. Take this declaration:

```json
{ "type": "url", "name": "github", "url": "https://api.githubcopilot.com/mcp/" }
```

Tool events for this server carry `github`. Names must be unique within an agent, so each of your three servers is identified unambiguously. The same string is the one you use as `mcp_server_name` in the server's `mcp_toolset` entry.